**Whoever can edit a memory store can also delete its memories**

On Claude Models on Google Cloud (Anthropic managed), the right to edit a memory store arrives together with four other rights. The same caller can add a memory (`POST /v1/memory_stores/{memory_store_id}/memories`), change one with `POST` or remove one with `DELETE` on `/v1/memory_stores/{memory_store_id}/memories/{memory_id}`, and redact a version (`POST /v1/memory_stores/{memory_store_id}/memory_versions/{memory_version_id}/redact`). These four routes and the store edit, `POST /v1/memory_stores/{memory_store_id}`, share one IAM permission, `memoryStores.update`, found in `roles/claude.user` and `roles/claude.admin`.